A systems programmer, Aurelio, is curious about the route a note takes when one of his Claude Code terminals tells another that a build finished. He also wants his release-branch session to stop getting such notes.

For sessions on the same machine, Claude Code delivers cross-session messages over a per-session socket on that machine, never through Anthropic servers. That statement concerns delivery between local sessions, not sessions in the cloud or on other computers.

To stop a session from receiving these messages, set `crossSessionInbound` to `refuse`:

```json
{
  "crossSessionInbound": "refuse"
}
```

Aurelio places it in the release checkout's `.claude/settings.local.json`, where a `refuse` applies over every other source. The `--settings` flag and other sources could override the same value in `.claude/settings.json` or user settings.